The Anthropic account team is one place to take a Claude Platform linking problem that troubleshooting hasn't solved, and Anthropic support is the other. Either can be contacted about an AWS account, Google Cloud project, or Azure subscription that won't verify or link in the Verification Portal. Support is reached through https://support.claude.com/en/articles/9015913-how-to-get-support. Whichever you pick, include your organization's name, the account's ID, and the exact message.